**Q: Is there a link I can print to look at the trace of a Claude Managed Agents session? My API key isn't in the Default workspace, if that matters.**

There is, and the workspace does matter. The trace URL has the form `https://platform.claude.com/workspaces/default/agents/sessions/{session.id}`. The `default` segment is correct for keys in the Default workspace. For a key like yours, replace `default` with your workspace ID.

With the Anthropic Python SDK, where `session` is the object returned by `client.beta.sessions.create`:

```python
workspace = "default"  # use your workspace ID if the key is not in the Default workspace
print(f"Trace: https://platform.claude.com/workspaces/{workspace}/agents/sessions/{session.id}")
```

The last path segment is the session's own `id`, so you can print the link right after the session is created.